A backend developer at a trade school is wiring course handbooks, stored as PDF files, into a Python app that calls Claude on Amazon Bedrock. Her first attempt puts the path `./handbook.pdf` into the message, on the assumption that a location is enough.

What Claude on Amazon Bedrock receives is the file's content. A PDF travels in a `"document"` object, and its required `"source"` field contains the file bytes, written as `"source": {"bytes": file_bytes}`. The bytes come from opening the PDF in binary mode with `"rb"` and reading it. The other two required fields are `"format"`, set to `"pdf"`, and `"name"`, the filename without its extension:

```python
with open("./handbook.pdf", "rb") as f:
    file_bytes = f.read()

handbook_block = {
    "document": {
        "format": "pdf",
        "name": "handbook",
        "source": {"bytes": file_bytes},
    }
}
```